**How to point self-hosted Claude Managed Agents at your SMTP server on Docker Compose**

Risk detection alerts leave a self-hosted Claude Managed Agents server by SMTP. These steps cover the connection to the mail server in a Docker Compose deployment.

1. **Find the name on the certificate.** The value of `mail.host` (`CMA_MAIL__HOST`) can be a hostname or an IP address, and the SMTP server's certificate has to match whichever you choose.
2. **Write the name in full.** On Docker Compose, give the full hostname, such as `smtp.example.com`.
3. **Keep the port out of the host.** `mail.host` takes no port. The port has its own setting, `mail.port` (`CMA_MAIL__PORT`), and you can omit it when your SMTP server listens on `587`, which is the default.
4. **Confirm STARTTLS.** The Managed Agents server connects with STARTTLS and nothing else. Setting `mail.port` to `465` prevents it from starting.
5. **Add the other required values.** A host alone is not enough, so include the sender and the recipients in the settings file.

```yaml
mail:
  host: smtp.example.com
  from: cma-server@example.com
  recipients:
    - alerts@example.com
```

This example has no `username`, which suits an SMTP server that needs no sign-in. Restart the server so that it uses the new values, keeping in mind that a restart fails a check that is running. Use a terminal with no `ANTHROPIC_`, `CMA_`, `SSL_CERT_` or proxy variables set, and the same `COMPOSE_FILE` value or `-f` options that started the stack.

```bash
docker compose up -d --force-recreate cma-server
```

Afterward, `docker compose ps cma-server` should show `healthy`.